**Test-driven development applied to documentation**

Applying test-driven development principles to documentation is the technique that the Superpowers plugin for Claude Code uses to teach the authoring and testing of new skills. A user who wants to write a skill of their own learns this approach from a dedicated part of the plugin, which its Claude marketplace page calls the writing-skills module.